**If I deactivate an employee in our Claude for government admin portal, does that wipe their Claude Desktop chats from the laptop they were using?**

It doesn't. Deactivating a user on the **Users** page of the organization admin portal ends their access: the account is signed out everywhere, sign-in is refused, and the seat is released. Their Claude Desktop conversations and projects, however, stay on the devices they used. That applies to each device where the person ran Claude Desktop, so consider any machines beyond the laptop.

Getting that content off a device is a separate step from deactivation. The Claude Desktop documentation describes how to do it under **Removing data**.